**Q: A colleague told me Anthropic has some kind of plugin for company lawyers, but that it only runs in Claude Code, which our legal department doesn't use. Is that right?**

A: The plugin exists, but it is not limited to Claude Code. The Legal Productivity Plugin, kept in Anthropic's GitHub repository anthropics/knowledge-work-plugins, is an AI-powered productivity plugin for in-house legal teams. It is primarily designed for Cowork, which is Anthropic's agentic desktop application. Claude Code is the second place where it works, so a legal department can use it in Cowork, its primary home, and a team that prefers Claude Code can run it there. The plugin assists with legal workflows but does not provide legal advice.